`agent.custom_tool_use` is the Claude Managed Agents event that carries a custom tool call, with `id`, `name` and `input`. A Python loop over the beta event stream stores each one by `ev.id`. When `session.status_idle` arrives with stop reason `requires_action`, the loop runs the tool for every ID in `ev.stop_reason.event_ids`, skipping IDs already answered. It exits on `end_turn` or `session.status_terminated`.

```python
tool_use_events, responded = {}, set()
for ev in stream:
    if ev.type == "agent.custom_tool_use":
        tool_use_events[ev.id] = ev
    elif ev.type == "session.status_idle" and ev.stop_reason:
        if ev.stop_reason.type == "requires_action":
            for event_id in ev.stop_reason.event_ids:
                if event_id in responded:
                    continue
                tev = tool_use_events[event_id]
                # run the tool with tev.name and tev.input, send user.custom_tool_result
                responded.add(event_id)
        elif ev.stop_reason.type == "end_turn":
            break
    elif ev.type == "session.status_terminated":
        break
```